The tool runner, which runs the agentic loop in Anthropic's Python and TypeScript SDKs, never closes a browser toolset (beta). As a result, one driver instance, the object that operates the browser, can serve several runs. Closing it is your job once you're done. Python code can hold the driver in a `with` block, and TypeScript code can call `await browser.close()` in `finally`, where `browser` is the driver.